After a merger, a group controller inherits teams that lay out their account checks in different ways and keep old files for different lengths of time. She needs a rule for each problem. The reconciliation skill in Anthropic's finance plugin gives one on standardization: use consistent templates and procedures across all accounts. It gives another on retention: maintain reconciliations and their supporting detail according to the organization's document retention policy. The skill names no fixed number of years, so the period comes from her company's own policy. She would choose one template and procedure for every team and apply the retention policy to both the reconciliations and the backup behind them. As the skill does not provide financial advice, qualified financial professionals should review reconciliations before sign-off.